**Checking a mod's shader before opening the app**

*Any lint for shader files? I ran validate on my `glow` mod and got `"ui.pointer" is not an event`, though my Desktop app is current.*

The check is `claude plugin validate`, an optional step that needs the Claude Code CLI. From `~/.claude/skills/`, run:

```shell
claude plugin validate ./glow
```

A passing shader shows `shader hooks/glow.ts: runs on any GPU` in the output. If a line in `glow.ts` is named as an error instead, fix that line.

Your message points to an old CLI. The CLI has a version number separate from the Desktop app's Code tab, and one older than v2.1.326 reports `"ui.pointer" is not an event`. Update the CLI and run the command again.